# Walkthrough: what the Claude Code CLI can do in a VS Code notebook

Suppose you have a Python notebook in VS Code and the Claude Code CLI connected through the VS Code extension's local `ide` MCP server. The CLI strips the server's tool list down before Claude receives it, leaving exactly two tools.

**You ask about the errors in a file.** Claude can call `mcp__ide__getDiagnostics`. This tool is read-only. It returns language-server diagnostics, meaning the errors and warnings shown in VS Code's Problems panel, and it can be scoped to a single file.

**You ask Claude to run some Python in the notebook.** The tool for that is `mcp__ide__executeCode`, which is not read-only, since it executes code in the active notebook's kernel. It depends on three things being in place: the Jupyter extension with the ID `ms-toolsai.jupyter`, a Python kernel, and an active notebook.

**The code shows up before it runs.** A new cell containing it is appended to the end of the active notebook, where you can read it.

**VS Code asks for a decision.** A Quick Pick menu offers **Execute** and **Cancel**. Selecting **Execute** runs the code. Selecting **Cancel** runs nothing, and pressing `Esc` has the same effect.

**A second request repeats the sequence.** Every call to `mcp__ide__executeCode` adds a cell and raises the menu again, because the tool is never able to run code silently.